An amateur astronomy planner answers questions such as when an eclipse peaks in Lisbon versus Auckland. The work mixes algebra, many-digit arithmetic, time zones and a small table of past events. Its developer wants these answers computed and asks what the sandbox offers.

The Claude API's code execution tool runs Claude's code in a Python 3.11 container that already holds the pieces. For math, sympy and mpmath are pre-installed. The utility libraries are tqdm, python-dateutil, pytz and sqlite3, so Claude can parse dates with python-dateutil, convert zones with pytz and keep the event table in sqlite3. The tool is declared without a schema:

```json
{
  "type": "code_execution_20260120",
  "name": "code_execution"
}
```

A dedicated astronomy package outside the pre-installed list is unavailable: the container has no internet access, so nothing can be installed at runtime.